# How to change the scopes that an agent requests

An agent in Claude Managed Agents may need different OAuth scopes than it started with. When it authenticates through a workload authorization grant (a beta feature, stored in a vault as a credential of type `wag`), the scopes can't be edited in place. An update can touch `display_name` and `metadata` only, and `scope` lives in `auth`, which is fixed at creation.

1. **Write down the current values.** Archiving clears `scope`, `aud_tenant` and `issuer` from a `wag` credential, so copy them beforehand.
2. **Check the new scope string.** It takes OAuth scope values separated by spaces, at most 16 of them and at most 512 characters in total. Scopes reserved by Anthropic aren't allowed.
3. **Archive or delete the old credential.**
4. **Create the replacement.** With the `ant` CLI, put `auth` in the `--auth` flag, because some releases silently drop `scope` when it arrives on standard input. Substitute your own vault ID, server URL and scopes.

```bash
ant beta:vaults:credentials create \
  --vault-id vlt_011CZkZDLs7fYzm1hXNPeRjv \
  --display-name Tickets \
  --auth '{type: wag, mcp_server_url: "https://mcp.example.com/mcp", scope: "tickets:read"}'
```

5. **Run a session.** A successful response to the create call says nothing about whether the server accepts the setup, since no contact with the MCP server happens at creation. The validation endpoint for OAuth credentials doesn't handle `wag` credentials either.

The same replacement procedure has a second use. If the authorization server has refused a grant, Anthropic waits before sending another, and that wait extends to newly created sessions. Sending a session one more message tries again, while replacing the credential requests a new token right away.